Plus AI credits are what get spent when a user creates or edits a presentation through Plus AI from Claude, and those actions also depend on the account having eligible access. These terms govern Plus AI MCP, a plugin on the Claude marketplace. A user begins with it by linking their own Plus AI account.